**Code review: budget handling in a Managed Agents job runner (Python SDK)**

The change adds spend caps to sessions in Claude Managed Agents (beta, header `managed-agents-2026-04-01`). It defines this budget, intended as $25:

```python
budget = {
    "type": "limit",
    "max_list_cost": {"amount": "25.00", "currency": "usd"},
}
```

**Comment 1: the amount.** `"25.00"` will be rejected, because decimal forms aren't accepted. `amount` counts whole US cents, so trimming it to `"25"` would give a 25-cent cap. Use `"2500"`. Keep it a string, which is how the API avoids float rounding, and make sure the formatter emits no leading zeros and never produces zero.

**Comment 2: the currency.** The code has to be uppercase ISO-4217. Write `"USD"`, the single supported value.

**Comment 3: timing.** The description says the runner will create sessions without a budget and attach one later to those that run long. That request returns a 400 error, since a budget can be attached only at creation. A session that starts with a cap can have it changed or removed at any time, so create it with one:

```python
session = client.beta.sessions.create(
    agent=agent.id,
    environment_id=environment.id,
    budget={
        "type": "limit",
        "max_list_cost": {"amount": "2500", "currency": "USD"},
    },
)
```

**Comment 4: detecting the pause.** The plan is to mark a job as finished when `session.thread_status_idle` carries `end_turn`. That can mislabel a capped session. If a thread's last request crosses the cap and also completes its turn, the thread reports `end_turn` while the session reports `budget_reached`. Read the session-level `stop_reason` to decide whether the budget paused the session.